Enterprise Frontier Safeguards (EFS, in beta) should get a new workspace on Claude Platform on AWS, even when the organization already has workspaces. For that workspace's **AWS region** setting, Anthropic recommends `us-east-2` to avoid network transfer costs. The recommendation is not a requirement, but the region you pick can't be changed later.